A new administrator inherits three requests from a robotics team: keep Claude from reading outside the project, limit where people add plugins from, and get a prompt before any `curl` command. He knows Claude Code's settings and wants to see how the app's keys line up.

Claude Desktop on 3P turns three keys into Claude Code managed policy for Code sessions:

- `blockReadsOutsideWorkingDirectories` produces `permissions.blockReadsOutsideWorkingDirectories`.
- `userPluginMarketplacesEnabled` set to `false` produces a `strictKnownMarketplaces` allowlist.
- Argument-scoped rules in `builtinToolPolicy`, such as `Bash(curl *)`, produce a `permissions.ask` rule for each rule set to `"ask"`.

All three take precedence over user and project settings, and a separately deployed Claude Code policy can replace them. Whole tools set to `"ask"` in `builtinToolPolicy` are handled differently: they are always applied.